How many sales calls actually include a product demo on screen? A sales operations analyst at a software reseller wants that number, and she needs a signal from Zoom for the moment a rep puts a screen up and the moment it comes down.

Zoom reports both moments as webhook events, the notifications it sends when something happens. According to the webhooks reference in the Zoom plugin, a partner-built Claude plugin in anthropics/knowledge-work-plugins, Zoom sends `meeting.sharing_started` when a screen share starts in a meeting and `meeting.sharing_ended` when the screen share ends.

She asks the team's developer to record those two event names as they arrive. Each `meeting.sharing_started` marks the beginning of a share, and each `meeting.sharing_ended` marks the end of one. The reference lists them as meeting events, so both carry the `meeting.` prefix.